Shell commands in Claude Desktop Code sessions on macOS and Linux run without the sandbox turned on when two Claude for Government settings combine. One is **Allowed workspace folders** left at **Any folder**, which is its default. The other is a `*` entry in **Allowed network hosts**, which permits tools to reach every host. An administrator puts that `*` in the list by choosing **Allow all**.